Chatbase customers consistently stuck with Claude after implementing it, according to Anthropic's case study on the customer support platform. The case study, which names no specific Claude model version, also says that Claude's natural tone and its understanding of context made it effective for customer support without requiring extensive customization.